**Q: Total beginner here. I have a Google Cloud project already. Is installing the SDK all I need before calling Claude Models on Google Cloud (Anthropic managed)?**

Not quite, because there is first-time setup to complete as well. Claude Models on Google Cloud (Anthropic managed) is the Claude API operated by Anthropic and reached through your Google Cloud project, and getting started involves three items. You need a Marketplace subscription, as this offering is billed through Google Cloud Marketplace. You need to enable two services. And you need an Anthropic organization, even though you sign in with Google credentials.

Having a project and an installed SDK therefore doesn't cover everything. Anthropic's documentation page for the platform walks through the setup steps.